**Zero data retention together with misuse detection**

An organization that wants zero data retention (ZDR) paired with safeguards that detect misuse is looking for the combination that Anthropic offers under the name Enterprise Frontier Safeguards (EFS). Anthropic characterizes the misuse-detection side of this pairing as "state-of-the-art safeguards for detecting misuse." To deliver the two together, EFS keeps data in cloud infrastructure that the customer controls.